**Side by side: the two requests in a one-call Claude tool exchange**

One tool, one user message, one call and one result need a pair of `client.messages.create` calls in the Anthropic Python SDK. Comparing them shows that only `messages` changes.

| Parameter | Request 1 | Request 2 |
|---|---|---|
| `model` | `"claude-opus-5-6"` | same |
| `max_tokens` | `1024` | same |
| `tools` | the list of tool definitions | same list, sent again |
| `tool_choice` | `{"type": "auto", "disable_parallel_tool_use": True}` | same |
| `messages` | the user's message | three messages |
| Purpose | obtain Claude's tool call | deliver the result, obtain the answer |

The three messages of the second request form the full history. First comes the original user message. Next is Claude's earlier reply, passed back whole as the assistant message. Last is a new user message holding a `tool_result` block, the structure that carries a tool's output to Claude.

```python
import json

# client, tools and response come from request 1
ask = "Schedule a 30-minute sync with alice@example.com and bob@example.com on Monday, March 30, 2026 at 10am."
tool_use = next(block for block in response.content if block.type == "tool_use")
result = {"event_id": "evt_123", "status": "created"}

followup = client.messages.create(
    model="claude-opus-5-6",
    max_tokens=1024,
    tools=tools,
    tool_choice={"type": "auto", "disable_parallel_tool_use": True},
    messages=[
        {"role": "user", "content": ask},
        {"role": "assistant", "content": response.content},
        {"role": "user", "content": [
            {"type": "tool_result", "tool_use_id": tool_use.id, "content": json.dumps(result)}
        ]},
    ],
)
```

One value links the two requests: `tool_use_id` must match the `id` of the `tool_use` block that the first response contained. The result itself is serialized with `json.dumps` before it goes in `content`.